**What does Ricoh USA do, and what did it have to do with Claude 2?**

Ricoh USA offers workplace solutions and digital transformation services, which are designed to manage and optimize the flow of information across businesses. As of August 2023, the company was using Claude 2 on Amazon Bedrock to infuse generative AI into its operations. Anthropic stated this in its August 23, 2023 announcement of Claude 2's availability on Amazon Bedrock, under the heading "Ricoh USA and AI-driven operations." Amazon Bedrock is a fully managed service that makes leading foundation models accessible via an API.